An engineer at a publishing house is mapping which sessions can erase files in its Amazon S3 bucket, which it holds for a Claude-based editing tool. One Anthropic role accepts three session labels, and she guesses that each label has its own narrow slice of access.

For the review role in the Enterprise Frontier Safeguards (EFS) customer-held bucket template, the split is two-way. The labels are source identities, which name a session's job. Only `anthropic-efs-review-removal` can delete. Its S3 actions stop at listing versions (`s3:ListBucketVersions`) and permanently deleting them (`s3:DeleteObjectVersion`) under `review-cases/`, `review-summaries/` and `review-notices/`.

The other two, `anthropic-efs-review-cases` and `anthropic-efs-review-responses`, each hold all the role's other grants. The role's other S3 statements exclude the removal identity and do not pick between those two:

```yaml
StringNotEquals:
  aws:SourceIdentity: anthropic-efs-review-removal
```

Her map needs one deleting identity and two with identical grants.